A promising estimate drawn from logs, or a faster stopwatch reading on one Claude API request, leaves open whether answers are still good enough. Only the eval can settle that, so the change is owed one appearance on it, either as part of a set of changes switched on together or in the passes that remove each kept change in turn. If the estimate came from logs, the change stays out of those crossed sets. A measured latency search describes such a change as having shown seconds only.